**How does a supplier award in claude-for-manufacturing link back to whatever kicked off the sourcing?**

Through `triggered_by`, a required object on the selection record that the `supplier-quote-request` skill writes. It says what started the sourcing event and has three permitted forms. A quote-started event uses `{kind: quote, inquiry_ref, line_no, operation}`. One that came from a supplier-caused flag uses `{kind: supplier_caused_flag, ncr_ref}`. The third form is `{kind: direct}`, which carries no further keys. The worked example in the plugin's supplier-bid contract sources black oxide because a customer quote needs it, so it uses the first form:

```yaml
triggered_by: { kind: quote, inquiry_ref: EH-RFQ-0912, line_no: 1, operation: "black oxide (OUTSIDE-FINISH)" }
```